**We put our reporting API key in the system prompt. Will Claude's web fetch tool still block a URL that carries that key?**

Not on credential grounds. The web fetch tool on the Claude API refuses a URL that appears to contain a credential, such as an API key or password, and returns `url_not_allowed`. The exception is a credential that appears in the system prompt or in the text of a user message, and yours is in the system prompt. A credential that shows up only in a tool result doesn't qualify.

The URL itself must still have appeared in an allowed source, and the system prompt isn't one for URLs. Placing the full URL in a user message satisfies both checks and lets the fetch go through.